`error.Error.Type.Raw()` gives the error type of a `BetaManagedAgentsSessionErrorEvent` in the C# SDK for Claude Managed Agents (beta). Use it for logging and then go on to the next event in the stream. This event is not a signal to leave the read loop. Should the session give up, it follows with an idle or terminated status event, and the loop makes its exit decision there.

```csharp
await foreach (var e in stream.Enumerate())
{
    if (e.Value is BetaManagedAgentsSessionErrorEvent error)
    {
        Console.Error.WriteLine($"Session error: {error.Error.Type.Raw()}");
        continue;
    }
    // Handle other events, including idle and terminated.
}
```